**Finding the TypeScript code for Foundry**

Priya, a backend developer at a logistics company, has been asked to call Claude from a TypeScript service through Foundry. Before she commits to a library, she wants to read its code and learn how long it has existed. She has searched for a standalone repository without luck.

The library she needs is the Anthropic Foundry SDK for TypeScript. It lives inside the `anthropics/anthropic-sdk-typescript` repository, in the `packages/foundry-sdk` directory, which is where she should browse.

On the question of age, version 0.2.0, released on 2025-11-18, added the Foundry SDK. Later releases of the package built on that one, including 1.0.0 on 2026-10-21 and 1.2.0 on 2026-12-09. Priya can note 2025-11-18 as the SDK's introduction date in her evaluation and continue her review in `packages/foundry-sdk`.